Noor juggles several tickets in one terminal. With Claude following up on a pull request, she wiped the conversation to begin the next ticket, and the follow-up vanished.

What she lost is a watch, Claude Code's ongoing work on a pull request, which starts after `/ship`'s review or when `/steward` is typed. Several of her own commands can end one, and the `Stopped watching` line shows which did:

- `you moved to another session`: `/clear`, `/resume`, or `/branch` can cause this.
- `another loop took its place`: she started a `/loop`. Before v2.1.331, this reads `its check-ins were replaced`.
- `your new command took over this session`: she ran `/ship` or `/steward` again.

Noor had typed `/clear`, so the first reason applies. If the `Stopped watching` line gives a command, typing it starts the watch again.